AI Fluency for Small Businesses, a Claude Academy course, advises checking AI research on regulations for gaps and for weak information. For gaps, the reviewer notes missing perspectives, such as whether the response addressed how the regulation affects businesses of the owner's size. For weak information, the reviewer flags anything that seems outdated, overly general, or that conflates rules from different jurisdictions.